# Decision guide: `/fork`, `/subtask`, or `/branch` in Claude Code

Claude Code has three commands for splitting off a second line of work. They differ in where you end up and where the result goes.

| What you want | Command |
|---|---|
| A copy of the conversation working in the background while you continue here | `/fork` |
| A side task handled by a subagent, with its result returned to this conversation | `/subtask` |
| To switch into a copy yourself | `/branch` |

## Choosing `/fork`

`/fork [prompt]` copies the current conversation into a new background session and leaves you in the original. The argument decides when the copy begins:

```
/fork add tests for the date parser
```

Given that prompt, the copy starts on the tests immediately. A bare `/fork` produces a copy that waits in agent view until it gets its first prompt. When agent view is turned off, the command behaves differently and starts a forked subagent instead.

## What happens to code changes

Claude Code instructs the copy to create a worktree of its own before it makes code changes. Two conditions limit this. The instruction is not given when the copy edits in place, and it requires Claude Code v2.1.221 or later.

## Leaving a background session

`/exit`, also available as `/quit`, normally exits the CLI. Inside a background session that you have attached to, the command detaches you and the session keeps running. Do not rely on `/exit` to stop background work.